**What Rust code can do with organization API keys (beta)**

Existing organization API keys can be listed, read and changed with the Anthropic Rust SDK, but no create or delete method is provided for them. Listing is `GET /v1/organizations/api_keys`, sent by `list(ApiKeyListParams)` and typed as `Page<BetaApiKey>`. Reading one key is a `GET` to `/v1/organizations/api_keys/{api_key_id}` through `retrieve(ApiKeyRetrieveParams)`. Changing a key is a `POST` to that same path through `update(ApiKeyUpdateParams)`. Reading and changing both resolve to `BetaApiKey`. The three methods belong to the beta accessor `client.beta().organization().api_keys()`.

```text
client.beta().organization().api_keys().update(ApiKeyUpdateParams)  -> BetaApiKey
```